**We're a small team with no named contact at Anthropic. Who do we ask for Enterprise Frontier Safeguards on Agent Platform, and should we mention anything up front?**

Without an account team, write to the Anthropic sales team at https://claude.com/contact-sales. Customers who do have an Anthropic account team go to that team instead. Either way, you're asking for two things: access to Enterprise Frontier Safeguards (EFS), which is in beta on Google Cloud's Agent Platform, and the setup guide.

There is one thing to raise before anything else. If data retention or data sharing is turned on for any Claude model in your Google Cloud projects, tell them first. Check every project and every Claude model before you reach out.